**Q: What's a plugin in Claude Cowork? Where do I get one at work?**

A plugin is a bundle that packages skills, connectors, and subagents together. Skills are instruction sets Claude loads dynamically for specialized tasks, and connectors link your apps and services so Claude can fetch data and act in them. A plugin combines such pieces, along with subagents, into one package that supports a repeatable workflow.

In an organization, plugins are available through the organization's private marketplace. Your admins curate what appears there and can control availability per team, so a colleague in another department may see a different selection than you do.